Every route on a Claude Enterprise MCP tunnel has a hostname, and a server certificate that you issue yourself has to account for all of them. You can do that entry by entry, with one DNS name per route hostname, or all at once with a wildcard over the tunnel's domain. Either way, the names go in the certificate's Subject Alternative Name. The all-at-once form is written like this:

```
*.<your-tunnel-domain>
```